**`clear_thinking`**

`clear_thinking` is a context editing edit on the Claude API that removes thinking blocks from prior turns. A thinking block holds the reasoning Claude produced on a turn, for example on its way to a tool call. Context editing, a beta feature under `context-management-2025-06-27`, has one other clearing edit, `clear_tool_uses`, which acts on older tool results instead. As with any context editing clear, the prompt cache is invalidated from the edited point forward.